**Q: What can I actually build from scratch with Windsor.ai for Social Ads in Claude? Is it the same on every platform?**

It differs by platform. Windsor.ai's listing for the plugin in the Claude marketplace names these things that it can create:

- **Meta Ads (Facebook and Instagram):** campaigns, ad sets, ads and lead forms, plus three kinds of audience: website, lookalike and customer list.
- **TikTok Ads:** campaigns, ad groups and ads.
- **LinkedIn Ads:** company list audiences, and ads made from existing posts.

Meta Ads has the longest list of the three. On LinkedIn Ads, the ad creation that Windsor.ai describes starts from a post that already exists.